**If token counting returns 501 on the Claude apps gateway, does Claude Code just estimate for free?**

That was my understanding: no token counting means a fallback to an estimate, at no cost.

On a Claude apps gateway (Anthropic's self-hosted gateway) that isn't always so. When token counting answers with a `501`, Claude Code can obtain the count by sending a model request, and that request is billed. This happens in two kinds of sessions:

- sessions where the user signed in through `/login`
- Claude Desktop sessions, if the gateway policy has `code` settings

The estimate you remember is the general behavior: when an LLM gateway omits the optional token-counting endpoints, Claude Code estimates context usage from character counts. The billed request is specific to the Claude apps gateway and those two session types.